A freelance translator named Tomasz returns to the same dozen client files day after day. Each time he starts a new chat he has to find the right PDF and upload it again, and he wants that step gone.

The listing for the PDF.net plugin for Claude addresses this complaint. It says the user's pdf.net library connects directly to Claude, with "no re-uploading every time." A pdf.net library is the collection of files a user keeps with pdf.net. Because that library stays connected, the listing describes files as "one message away." For Tomasz, this means keeping his client PDFs in his pdf.net library, adding the PDF.net plugin from the Claude marketplace, and referring to a document in his message when he needs it.